**MCP connector and MCP tunnels: retention status**

The MCP connector and MCP tunnels are the Claude API's two MCP features, and neither is eligible for zero data retention (Legacy ZDR or the beta Enterprise Frontier Safeguards ZDR) or HIPAA readiness. The connector is used by sending `mcp_servers` on `/v1/messages`, and its data is retained according to standard policy. MCP tunnels (`/v1/tunnels`) is a research preview. The Security model section of the MCP tunnels on Claude Platform page describes its data-flow boundary and subprocessors.